**A contractor working in someone else's codebase**

Hired to fix a booking bug for a pottery studio, a contractor runs Claude Sonnet 5.5 as a coding agent at `xhigh` effort. The client wants the fix and nothing more, yet the model keeps supplying tests and docs alongside it.

One paragraph in the system prompt limits changes to what was explicitly requested:

```text
When the work the user asked for is done and checked, stop and report. Don't add features, tests, files, docs, or refactors that weren't asked for. If you think one would help, mention it at the end instead of doing it.
```

For this purpose the paragraph is added alone. At `xhigh` and `max` effort, it reduces Claude Sonnet 5.5's unrequested additions and makes changes smaller overall. It also directs the model to mention helpful extras at the end, so the contractor can pass them to the client as suggestions.